A bootstrap endpoint, which delivers connection settings to Claude Office add-in users individually, can change some details without a log-out. Those details are the token or URL of an LLM gateway connection, and the API key of a Microsoft Foundry connection to the same resource. Delivering a new LLM gateway URL this way deletes nothing at the time of the change. Conversations in every app, Outlook included, do stop appearing in chat history until the URL changes back, and they still count toward the 50 that each app keeps.